**Reading exercise: a request and its response for a Claude Enterprise invite**

Compare this Python SDK call to the Admin API with the invite object that follows it, then answer the questions.

```python
client = anthropic.Anthropic()

invite = client.organization.invites.create(
    email="newhire@example.com",
    role="managed",
    rbac_group_ids=["rbac_group_01UvWxYzAbCdEfGhIjKlMn"],
)
```

```json
{
  "type": "invite",
  "id": "invite_01QrStUvWxYzAbCdEfGhIj",
  "email": "newhire@example.com",
  "role": "managed",
  "invited_at": "2026-07-06T16:20:11Z",
  "expires_at": "2026-07-27T16:20:11Z",
  "accepted_at": null,
  "status": "pending",
  "rbac_group_ids": ["rbac_group_01UvWxYzAbCdEfGhIjKlMn"]
}
```

*1. Which values came from the caller?* Three did: `email`, `role` and `rbac_group_ids`. The expiry did not, because the server assigns `expires_at`.

*2. How can you tell that the invite is still unanswered?* Its `status` is `"pending"` and its `accepted_at` is `null`, which is how a newly created invite looks.

*3. Is the person in the group yet?* No. The optional `rbac_group_ids` field names groups, by IDs that begin with `rbac_group_`, and the assignment takes place when the person accepts.

*4. Did anything happen outside the API?* Yes. The call sent the invitation email to `newhire@example.com`.

*5. Which scopes did the Enterprise Admin API key hold?* A scope is a permission attached to the key, and this request needed two: `write:members` and `write:rbac_groups`. A non-empty group list calls for the second one, because joining a group can grant the permissions attached to that group's roles. The `managed` role calls for it too.

*6. How does the script read the result?* Through attributes such as `invite.id` (prefixed `invite_`), `invite.status` and `invite.expires_at`.